`codeModeWithSandboxEnabled` is a boolean managed configuration key in Claude Desktop that allows Code Mode where the sandbox is required. It was added in v19.39161.1 (2026-12-17), an entry that also covered 19.39161.0, which some computers got first. MDM deployments through a plist or the registry use the key name directly. Local-file and bootstrap remote configurations place it under `codeSurface`, as in this example that sets it to `true`:

```json
{
  "codeSurface": {
    "codeModeWithSandboxEnabled": true
  }
}
```